The JSON on the Enterprise Admin Console's **Claude Code** page also reaches Code sessions in Claude Desktop 19.56994.0 or later. Its hooks and restrictions apply there whether or not developers sign in from Claude Code, and hooks that were already saved start to run. If a hook's `onFailure` is `block`, the admin must install the hook's program on every computer that runs Claude Desktop. Otherwise, Claude Code blocks each tool call that the hook matches.